**Q: `/rewind` in Claude Code won't restore my code changes, even though `fileCheckpointingEnabled` is on in my settings. What could override it?**

Look for the environment variable `CLAUDE_CODE_DISABLE_FILE_CHECKPOINTING`. When set to `1`, it disables file checkpointing, and the `/rewind` command is then unable to restore code changes. It overrides the `fileCheckpointingEnabled` setting, so the setting being on doesn't help while the variable is in effect. Print it in the shell you launch Claude Code from:

```bash
echo $CLAUDE_CODE_DISABLE_FILE_CHECKPOINTING
```

Also check the `env` key in your `settings.json` files. Removing a variable from a settings file doesn't unset it in a running session, so relaunch `claude` after deleting the line.